**Code review says my file download should clean up after itself**

*A reviewer flagged that I fetch a file with the Anthropic Java SDK, save it, and leave the response hanging around. What's the tidy version? The target path may already hold an older copy.*

Declare the `HttpResponse` in a try-with-resources statement, and copy its body to the path with `Files.copy`. The `StandardCopyOption.REPLACE_EXISTING` option replaces the older copy.

```java
import com.anthropic.core.http.HttpResponse;
import java.nio.file.Files;
import java.nio.file.Paths;
import java.nio.file.StandardCopyOption;

try (HttpResponse response = client.files().download(params)) {
    Files.copy(
        response.body(),
        Paths.get(path),
        StandardCopyOption.REPLACE_EXISTING
    );
} catch (Exception e) {
    throw new RuntimeException(e);
}
```

`HttpResponse` is the SDK's binary response type. The variable `path` is the destination on disk, `params` is the download's params object, and `client` is your `AnthropicClient`.